A response with no answer in it, after a hard problem was sent to Claude Sonnet 5.6 at `max` effort, can mean that thinking consumed the whole output allowance first. This can occur at other effort levels too, though `max` makes it most likely. Either turn effort down or enlarge the allowance, keeping within the ceiling of 128,000 tokens and streaming the response if the value is large. The allowance in question is the `max_tokens` parameter, which covers thinking as well as the reply.